**Metadata that users see for a Claude Code plugin**

*Which fields should I fill in so my plugin doesn't look empty to people? I put "see our wiki" as the homepage for now.*

Replace that placeholder, because `homepage` must parse as a URL. Plain text like "see our wiki" doesn't qualify.

Before releasing a Claude Code plugin, set these four fields in `plugin.json`:

- `description`
- `author`
- `homepage`
- `repository`

Add a `README.md` as well, placed at the plugin root. The label users see for the plugin is controlled by another `plugin.json` field, `displayName`, which is separate from the permanent kebab-case name such as `deploy-helper`. Filling in this metadata is one of the steps to finish before the plugin's first release.